**Can Claude work with what's in my Notion and Slack, or am I stuck pasting text in?**

Connectors solve this. A connector links Claude to one of your tools so that Claude can work with your actual data. Slack and Notion both have connectors, as do Google Workspace and many more tools.

To see what is available and set one up, go to the Connector Directory, which is where you browse and connect your tools. If you rely on something other than Google Workspace, Slack, or Notion, check the directory for it, since those three are only examples from a longer list.